# Who does what when a deployment with grants changes release

Workload authorization grants (WAG) are in beta for self-hosted Claude Managed Agents. They let the server obtain an OAuth access token per agent from the authorization server that protects an MCP server. A release change involves several parties.

**The server's operator** reads the incoming release's `CHANGELOG.md` before an upgrade, looking for changes to grants.

**Each authorization server's administrator** hears about those changes from the operator.

**A caller that can read every vault**, such as an `admin`, saves the API's record of each active `wag` credential before a rollback.

**Client owners** stop sending the `self-hosted-2026-12-01` beta if the target is 0.17 or earlier. Such a release refuses that beta on environment and skill requests. It also lacks grants and can't start while `agent_identity.wag` is set.

**Whoever repairs credentials** acts when the target has grants. After `agent_identity.wag` is set, each missing or changed credential is replaced with the request that first gave access:

```bash
ant beta:vaults:credentials create \
  --vault-id vlt_011CZkZDLs7fYzm3hXhGLUvx \
  --display-name Tickets \
  --beta managed-agents-2026-04-01,self-hosted-2026-12-01 \
  --auth '{type: wag, mcp_server_url: "https://mcp.example.com/tickets", scope: "tickets:read"}'
```

Pass `auth` through `--auth`, since some `ant` releases silently drop `scope` from standard input. If the scope that you sent is missing or `null` in the response, delete that new credential and add it again.

**The operator finishes the rollback.** After a restore, the operator repeats deletions made since the backup and stops any previously stopped agent access again. The hosts of `wag` credentials and authorization servers, which were kept out of the old release's settings, go back only after all of that.